"I typed 2000, so is that our limit for the whole project?" asks the developer of a public library's book-tagging tool. The tool's sessions are started by a Claude Managed Agents deployment (beta, header `managed-agents-2026-04-01`), configured with this object:

```json
{
  "budget": {
    "type": "limit",
    "max_list_cost": { "amount": "2000", "currency": "USD" }
  }
}
```

The amount is in US cents, so `"2000"` means $20. That cap is copied onto every session the deployment starts, and each run is bounded on its own. Ten runs can therefore each spend up to about $20, because the budget does not limit the deployment's cumulative spend.

A deployment accepts the `budget` object both at creation and in an update. Spend is measured as list cost, meaning consumption priced at public list rates.